Dispatchers at a courier company call on Claude from Slack, and planners run Cowork in the cloud. A developer building an internal FAQ from their most common questions queried the Compliance API's local session endpoints, which cover users' machines and Claude add-ins, and didn't find these conversations.

They come from the remote session endpoints. This family returns Cowork sessions that run in the cloud, Claude Tag sessions started in Slack, and sessions in the new projects experience. It uses a Claude Enterprise Compliance Access Key with `read:compliance_user_data`. Cowork coverage is stable, while coverage of Claude Tag and the new projects experience is in beta.

Two limits affect the FAQ builder. Remote transcripts do not include every message that Claude received, and not every `user` message is from a person. Treating each `user` message as an employee's question could put text that nobody typed into the FAQ.